Release manager Gareth has a Claude Code script that authenticated fine with his one-year subscription token. He added the `--bare` flag, and now the token appears to be ignored even though the variable is still exported.

Bare mode is the cause. Claude Code doesn't read `CLAUDE_CODE_OAUTH_TOKEN`, the variable that holds a `claude setup-token` token, when it runs in bare mode. A script that passes `--bare` has to authenticate in one of two other ways:

- `ANTHROPIC_API_KEY`, set to a key from the Claude Console
- an `apiKeyHelper`, a script whose output supplies the credential, suited to dynamic or rotating ones

Gareth chooses the key:

```bash
export ANTHROPIC_API_KEY=your-key
```

Anthropic profiles and federation variables are no substitute here, since bare mode doesn't read those either.